**How do I get one comparison instead of three charts?**

*I want my scenarios in a single view I can compare at a glance, not a stack of separate charts. What wording matters?*

Two phrases do the work in a Claude app chat. Ask for the scenarios "side by side," and ask for a toggle "between dollars and percentages." That combination is what leads Claude to build a single comparison view rather than three standalone charts. For example: "Show me three scenarios side by side: we lose the grant, we stay flat, it grows a bit. I want to flip between dollars and percentages." Include your total and category split in the same message.